**An agent that cleans data and needs somewhere to put it**

A bike-share operator wants an agent to tidy a messy trip export, look at a photo of a station map, and hand back a corrected file. The first attempt tries to overwrite the export in place.

Managed Agents works with the Files API in both directions. An uploaded file can be mounted in the session's sandbox as a session resource under `/mnt/session/uploads`. That mount is read-only, so the export can't be edited there. The map photo can instead be referenced by `file_id` in an `image` block of a `user.message` event, and a `document` block works the same way for documents.

The agent should write its corrected file to `/mnt/session/outputs/`, from which the Files API can download it. This works on the Claude API, Claude Platform on AWS and Claude Models on Google Cloud (Anthropic managed).